**Wispr Flow plus Claude: summaries work on one recording at a time only, correct?**

Not correct. With the Wispr Flow integration connected, Claude can summarize and extract from any single recording or from a series of meetings. The Wispr Flow listing in the Claude marketplace names three things Claude can pull out: action items, decisions and open questions. You could ask for the decisions from one recorded call, or for the questions still open across a whole run of meetings. The integration's tool list also includes `list_meeting_series`.